**A missing colon, found and fixed in two tool calls**

Line 19 of a Python file, `primes.py`, reads `for num in range(2, limit + 1)` with no colon at the end, which is a syntax error. Asked to fix the file through the Claude Messages API, `claude-opus-5-6` in this example reads it before changing anything. It then requests that the line become `for num in range(2, limit + 1):`, and the application makes the edit. The read is the `view` command and the fix is the `str_replace` command, both from the text editor tool `str_replace_based_edit_tool`.